A sales lead wants to tell a prospective client when the company's Zoom app will be available to install, and asks the developers how long the wait is after they hand it in. According to the Zoom plugin's Marketplace Publishing & ISV Guide, the review period for a Zoom App Marketplace submission typically takes 2-4 weeks. The figure is a typical range and covers only the review step. In the guide's order of publishing steps, the review period follows submission in the Marketplace portal and comes before addressing feedback, where the team fixes any issues found. Approval, when the app goes live, comes after that. The date given to the client should allow for the 2-4 weeks plus whatever time the fixes take.